Two firms have merged, and the systems administrator of the combined company is mapping which Microsoft identity environments were ever attached to their Claude organization. So far she has pieced this together from old email threads.

The Claude Compliance API holds the direct record. Linking a Microsoft Entra tenant to the organization appears as `org_entra_tenant_linked`, and unlinking one appears as `org_entra_tenant_unlinked`. She passes either name, or both, in the optional `activity_types[]` query parameter of the activities endpoint:

```http
GET /v1/compliance/activities?activity_types[]=org_entra_tenant_linked
```

The word "tenant" has a second meaning for this endpoint: it lists activities for the authenticated tenant, which is the caller's parent organization, or the organization itself when there is no parent. That is distinct from the Entra tenant named in these two types.